A developer building a sales dashboard lets managers ask questions about exported spreadsheets. The current approach pastes the rows straight into the prompt of a Claude API request. It is expensive, and the totals that come back are frequently wrong.

Claude Platform offers a better route: handle the data files through code execution, so that the questions are answered by running code on the file. Anthropic tested this on a data task of 25 questions with prompt caching turned off. Cost fell by 92%, the task ran faster, and accuracy went up, from 7 correct answers to 25 of 25.

That 92% figure was measured without caching, so a dashboard that already caches its prompt should measure its own saving. A simple outcome check, such as whether a row count is correct, recorded beside cost per task, shows whether moving the spreadsheets to code execution helps on both counts.